A support team lead wants Claude Tag sessions to look up orders in the shop's order system, and his first idea is to paste the system's token into the conversation so that the session can use it. A Claude Tag Bundle credential is the better fit. It is a secret that a Bundle holds for an outside service. Claude Tag adds the secret to the requests that a session sends to that service, and it does not give the secret to the session, so the lookups authenticate without the session holding the token.

In the Claude API's beta, the credential is the `BetaClaudeTagBundleCredential` object. The Update Bundle Credential endpoint, `POST /v1/organizations/claude_tag/bundles/{bundle_id}/credentials/{credential_id}`, returns this object after a change to the credential's hosts, paths, name or authentication.